The "Implementation Quality" checklist in the mcp-builder skill's Node/TypeScript guide (anthropics/skills, for projects already on `@modelcontextprotocol/sdk` v1) opens with a focused implementation: the most important and valuable tools are the ones built. Every tool is registered using `registerTool` with complete configuration, including `title`, `description`, `inputSchema` and `annotations`. The annotations `readOnlyHint`, `destructiveHint`, `idempotentHint` and `openWorldHint` must be set correctly, as in the guide's search example.

```typescript
server.registerTool(
  "example_search_users",
  {
    title: "Search Example Users",
    description: `[Full description as shown above]`,
    inputSchema: UserSearchInputSchema,
    annotations: {
      readOnlyHint: true,
      destructiveHint: false,
      idempotentHint: true,
      openWorldHint: true
    }
  },
  async (params: UserSearchInput) => {
    // Implementation
  }
);
```